Someone on a ski-resort snow-report team suggests committing `egress-ca.key` to the repository "in case we need it later." The file was produced while setting up the outbound proxy for their agents on Kubernetes.

It should be deleted. For the egress gateway of self-hosted Claude Managed Agents, `egress-ca.key` is the private key of the certificate authority (CA), and anyone who holds it can impersonate any website to your sandboxes. The file is needed when you store the CA in the cluster:

```bash
kubectl -n cma create secret tls cma-egress-ca --cert=egress-ca.crt --key=egress-ca.key
kubectl -n cma-server create configmap cma-egress-ca --from-file=ca.crt=egress-ca.crt
```

The TLS secret in `cma` receives both certificate and key, while the config map in `cma-server` receives only the certificate. Remove the key file after these commands. The certificate, `egress-ca.crt`, uses the P-384 curve and is valid for 825 days.